Finding out who is advertising in a niche at this moment, and what a given brand has in its public ad library, is the research work covered by one Claude plugin. It can take in a brand's whole public ad library from Meta and from TikTok, and, by its listing's own claim, it identifies verified competitors that are currently running ads in the user's niche. That plugin is AdWhispr Ads.